**Q: How much tracing code do I have to write to see what my hosted Claude Agent SDK agent does on each turn? I'm running the Python research agent from the Claude Cookbook's "Hosting your agent" notebook.**

None. The Claude Agent SDK already emits OpenTelemetry spans for every turn and every tool call. You only tell it where your collector is, using two environment variables:

```
OTEL_EXPORTER_OTLP_ENDPOINT=http://your-collector:4317
OTEL_SERVICE_NAME=research-agent
```

Replace `your-collector` with your collector's host. Where the variables go depends on the host: `docker-compose.yml` for Docker, `modal_app.py` for Modal, or the Deployment for Kubernetes. The notebook's HTTP server, `server.py`, needs no code changes for this.